The owner of a small brewery, who is the Primary Owner of its Claude Team organization, has just saved his bookkeeper's email as the person staff should ask about seats. He opens his own account page to admire the result and finds no sign of it.

Nothing is broken. He set an internal help contact, the person or team members contact about access, seats, and features the organization manages, which is available on Claude Team and Enterprise plans. The Primary Owner doesn't see this contact on their own account page. To check how it looks, he asks another member, such as his taproom manager, to open Settings > Account. She should find "Your organization's help contact" with the bookkeeper's address and name, if he added one. She needs to check somewhere other than the Claude mobile apps, where the contact doesn't appear.